# The Five Task Statuses in the MCP Tasks Extension

SEP-2663, the Tasks Extension proposal for the Model Context Protocol (MCP), was created on 2026-04-27 and has Final status. It is kept as a historical record of the accepted design, and the current MCP specification is authoritative for later changes. The proposal lets a server answer a `tools/call` request with a task, a durable state machine identified by a server-generated task ID, which the client checks with `tasks/get`. At any moment the task's `status` holds one of five values.

**`working`** says that the server is processing the request right now.

**`input_required`** says that the task cannot proceed until the client supplies something. The `tasks/get` response lists the outstanding server requests in `inputRequests`. Inspecting that field is a MUST for the client, and replying through the `inputResponses` field of later `tasks/update` requests is a SHOULD.

**`completed`** says that the request finished successfully and that its output is in `result`. A tool call whose result carries `isError: true` belongs here too, because the tool still returned a result.

**`failed`** is narrower than its name suggests. It applies only when a JSON-RPC error occurred during execution, and the task then carries the JSON-RPC error details in `error`. Using `failed` for any error that is not a JSON-RPC error is prohibited (MUST NOT).

**`cancelled`** says that the request was cancelled before it completed.

Any of the five can be accompanied by the optional `statusMessage` string, for example a progress description on a `working` task or a reason on a `cancelled` one.